**Check first: the catalog may already be there**

On her first day, Nadia follows an old onboarding note to register the company's Claude Code add-on catalog by hand. Claude Code refuses with `Cannot add marketplace "<name>": its source doesn't match its extraKnownMarketplaces entry in user or managed settings`, and she starts hunting for the right address.

She may not need one. The catalog is a plugin marketplace, and the `extraKnownMarketplaces` setting declares it already. Claude Code registers marketplaces declared in settings on its own. If she is happy with the declared source, her first step is to run this in a Claude Code session:

```text
/plugin marketplace list
```

If the list shows the name, the marketplace is already registered and there's nothing to add. If the list doesn't show it, she adds it with the source typed the way the settings entry writes it.